`paths:` is a frontmatter field available in Claude Code rules and skills. Beginning with Claude Code 2.1.84, the field accepts a YAML list of globs, which are wildcard patterns for file paths. The change applies to both kinds of file, so a rule or a skill can give its globs as list items under `paths:`.